A support engineer, Mateo, installed a Claude Code plugin that comes with its own server for extra tools. The server isn't working, and restarting from the same terminal has changed nothing.

The plugin bundles an MCP server, and the **Errors** tab in `/plugin` reports problems with it in the form `Invalid MCP server config for "<server>": <error>`. What to fix depends on the error after the server name. Mateo's reads:

```text
Missing environment variables: <names>
```

The message lists the variables that are absent. He sets those variables in the shell he starts Claude Code from, then starts a new session. Both steps are part of the fix: the values go in the launching shell, and a fresh session follows.